Something odd happens in a veterinary chain's stock-audit service. Claude writes intermediate files for twelve clinics, the job pauses, the service resumes it, and those files are gone. The resume call copies the first request's settings exactly.

That copy is the bug. After a `pause_turn` stop reason from an Agent Skill, a Claude Messages API request with no container ID runs in a new container, the code execution environment where Skills run. Files made earlier in the turn are lost.

The fix is one field. Put the paused response's container ID in `id`, inside the same `container` object that holds `skills`. In the Python SDK:

```python
response = client.messages.create(
    model="claude-opus-5-6",
    max_tokens=4096,
    container={
        "id": response.container.id,
        "skills": [{"type": "anthropic", "skill_id": "xlsx", "version": "latest"}],
    },
    messages=messages,
    tools=[{"type": "code_execution_20250825", "name": "code_execution"}],
)
```

Here `messages` ends with the paused response's content as the assistant turn.